**Q: Adding a classification call before every Claude request costs something. How do I tell whether it's worth it?**

Classifying first and then sending the request to a specialized pipeline is a routing workflow, and it works well under four conditions:

- Your application handles diverse types of requests that need different approaches.
- You can clearly define categories that cover your use cases.
- Claude can handle the categorization step reliably.
- The performance benefit of specialized processing outweighs the overhead of the routing step.

The fourth condition speaks directly to your concern. The routing step is an additional Claude call made before the specialized processing, so weigh that overhead against how much better the specialized pipelines perform for your requests.